**Getting a 400 that mentions `defer_loading`. I set it on all my tools so Claude starts with none. What's wrong?**

Deferring all of them is the probable cause. On the Claude API, `defer_loading: true` keeps a tool out of Claude's context until a message or tool search result refers to it. A request should declare at least one tool that isn't deferred, or it can get a 400 error that names `defer_loading`.

Leave one tool without the setting, and defer the rest. Make that choice on the first request, because on models with preserved thinking, turning `defer_loading` on or off later counts as changing `tools` and can invalidate earlier thinking.